**Where quoted hours come from in Claude for Manufacturing**

To derive hours, the `quote-build` skill needs machine classes with each one's work centers, cell, setup hours and tool-change time. It also draws on SFM and chip load by material and tool class, or the name of the plant's Fusion tool library in their place. A variance-flag threshold and a stale interval for cost history complete the set. When the plant has already supplied a routing or asset export in setup Step 2 or 3, most of these become "confirm or correct" questions. The set is called machining data, gathered in Step 7 of the Claude for Manufacturing `onboarding` skill.